The `notifications/tasks/created` notification enables fire-and-forget request processing in the Model Context Protocol (MCP) proposal SEP-1686 (created 2025-10-20). A server can accept a request, begin processing, and send the notification after the task exists, without blocking the initial request/response cycle. This matters most for servers that dispatch work to background systems or queues: they acknowledge the request immediately and notify the client when the background system confirms task creation. SEP-1686 records the experimental tasks feature of the `2025-11-25` specification and is preserved as history, so later protocol changes are not reflected.